**Q: My understanding is that Carta Healthcare started out with NLP and only later switched to language models. True? And why Claude?**

True. Carta Healthcare's early systems used natural language processing (NLP) to extract clinical registry data automatically, but pattern recognition could not replicate clinical judgment. In Anthropic's April 8, 2026 article, Hannah Glaser, Applied AI Applications Manager at Carta Healthcare, said: "That's where Carta Healthcare started years ago with NLP, and it's exactly why we moved to LLMs." The company evaluated several large language models before settling on Claude, with no version named. Glaser explained the choice this way: "No other model we evaluated showed the same capability for understanding and interpreting clinical documentation."